If Workday Developer Agent can't be reached while a developer is using it from Claude Code to work on a Workday Extend app, there is a built-in command for checking the setup. It looks at the Workday CLI (`wdcli`) installation, the sign-in, and the extension in the IDE, which is VS Code or Cursor. The Workday Developer Agent plugin for Claude Code supplies it under this name:

```
/dev-agent-doctor
```